**The `catch` block in the TypeScript upload handler**

The `catch` block of the `tools/call` handler in Anthropic's TypeScript sample for Claude file uploads (`@modelcontextprotocol/server` 2.4.0, experimental MCP extension `io.modelcontextprotocol/files`) sorts errors into two groups. A `ProtocolError` is rethrown. Any other error becomes a generic result with `resultType: "complete"` and `isError: true`. When logging, record the error's type and not its text, because the text can hold a URL.

```ts
} catch (error) {
  if (error instanceof ProtocolError) throw error;
  // Log the error's type, not its text, which can hold a URL.
  return {
    resultType: "complete",
    isError: true,
    content: [{ type: "text", text: "The tool failed. It might have done part of its work." }]
  };
}
```